**Lost the email. How do I download an old Claude Team plan invoice?**

An organization owner can get any invoice from the organization's account. On a Claude Team plan purchased directly on the web, the steps are:

1. Find the Invoices section.
2. Click "View" next to the invoice you want. A new Stripe tab opens.
3. Click "Download invoice."

If you aren't an owner, ask one to download it for you. Someone with access to the organization's billing email inbox can also look there, since Anthropic emails the invoice after each charge under the subject line "Your receipt from Anthropic."